A nightclub owner is asked to back an industry study and wants evidence that officials actually read such things. Anthropic's case study on Audience Strategies offers a record for the "State of Electronic Music" report, which covers the UK's £2.4 billion electronic music sector. The edition produced with Claude's help, current when the case study was written, was directly cited in three local authority nightlife strategy documents. It was also referenced in parliamentary discussions on cultural spaces. The team had never seen that level of governmental engagement before. The case study attributes the impact to the report's expanded scope and diversity: Claude processed and synthesized hundreds of thousands of words, which let the researchers include more diverse voices than ever.